When a Claude Cowork task involves the page a person already has open in Chrome, or an account they have already signed in to there, Claude can work directly in that person's Chrome browser. This takes an extension, which must be deployed or installed in the user's browser first. The extension is Claude in Chrome, and it differs from Cowork's built-in browser, which is Claude's own browser and needs no installation.